**Our new AWS account gets 400s about thinking blocks on Claude Haiku 5.5 in Bedrock, but our older account doesn't always. Why would the account matter?**

The date of first use matters on two platforms: Amazon Bedrock and Claude Models on Google Cloud (Google managed). The error comes from the prefix check, which fails when `system`, `tools`, or earlier messages changed after Claude produced a thinking block.

For Claude Fable 5.1, Claude Opus 5.5, Claude Sonnet 5.5, and Claude Haiku 5.5, with `prefix_mismatch_behavior` unset, the 400 error applies to AWS accounts or Google Cloud projects that first used any Claude model on that platform on or after August 31, 2026. Those that started earlier can get either result: a 400 error, or no error with the failing blocks reaching the model.